**`auto` and `always_ask` require the latest SDK for runner-served tools**

`auto` and `always_ask` are safe to set on a Claude Managed Agents tool served by the SDKs' session tool runner or environment worker only after you move to the latest SDK. An older release can run every call, including one that was denied. The latest release holds a call evaluated as `ask` until your code sends its `user.tool_confirmation`. The types for the new fields need that release as well.